The exit condition of the model×effort walk has two parts, and both must hold. The walk is the stage of an eval-driven Claude cost-reduction search that probes cells, each cell being one model paired with one effort level. First, no unprobed cell projects a cost under that of the incumbent, the current best cell. Second, the walk's extension trigger is quiet. With both satisfied, the walk has stopped itself and the incumbent is the answer. If either part is unmet, the exit condition has not been reached.